To see exactly which issuer string your identity provider writes into its tokens, decode the JWT's payload with `jq`:

```bash
jq -rR 'split(".")[1] | gsub("-";"+") | gsub("_";"/") | @base64d | fromjson | .iss' <<< "$JWT"
```

The output is the `iss` claim. Anthropic's Workload Identity Federation accepts it only if every byte agrees with the registered issuer address, scheme and trailing slash included, and answers any difference with `401 authentication_error`. The setting to compare it against is `issuer_url`.